Network egress from a self-hosted Claude Managed Agents sandbox is whatever your VPC or firewall allows, and that matters for tracing. OpenTelemetry spans for the tools that the sandbox runs come from the SDK environment worker (available in Python, TypeScript and Go), so the sandbox needs a route to the tracing backend. Reachability is only half of the setup. The worker's own process must also have a tracer provider registered before it emits these spans.